**The typical 3-5% rebalancing threshold**

A range of 3-5% is given as the typical rebalancing threshold in a client's Investment Policy Statement (IPS), the document that holds target allocation, risk tolerance and constraints. The number that counts is the one in the client's own IPS: any drift from target allocation beyond it is to be flagged. Both the instruction and the typical range come from the `client-review` skill in the meeting-prep-agent plugin of Anthropic's anthropics/financial-services GitHub repository.